# Worked example: preparing a monorepo for Claude Code

A team keeps two packages in one repository and maps each requirement to a Claude Code feature and the release that introduced it.

```text
repo/
  packages/
    api/.claude/skills/
    web/.claude/skills/
```

**Skills beside each package.** The layout relies on version 2.1.6 (January 13, 2026), which added automatic discovery of skills in nested `.claude/skills` directories when working with files in subdirectories. Work on files under `packages/api` is the kind of case this covers.

**Fewer approvals.** The team writes its skills without hooks and without additional permissions, because version 2.1.19 (January 23, 2026) allowed such skills to be used with no approval step.

**Repository setup.** Preparation and upkeep tasks go on the `Setup` hook event from version 2.1.10 (January 17, 2026). The flags `--init`, `--init-only` and `--maintenance` were the triggers it shipped with, so a new teammate can run:

```bash
claude --init
```

**Notes for the model.** To hand Claude package-specific conventions from a hook, the team uses a `PreToolUse` hook that returns `additionalContext`. Version 2.1.9 (January 16, 2026) added support for that return value.

**A chosen home for plans.** The `plansDirectory` setting, also from 2.1.9, controls where plan files are stored.

**Exact plugin versions.** The team's marketplace entries pin each plugin to a specific git commit SHA, a capability from version 2.1.14 (January 20, 2026). To locate a plugin afterwards, a teammate types in the installed plugins list, which that release made filterable by name or description.